**Two operators watch the same Claude Managed Agents session from separate clients. One denies a custom tool call while the other is still deciding. What if the second one then approves?**

With a simple handler, the tool runs anyway. In Claude Managed Agents (beta), a custom tool call can close while someone is approving it. Another client's denial does this, and so can an interrupt. This Python branch on `evaluated_permission`, using your own `approved_by_user` and `call_tool` functions, never checks for that:

```python
if event.evaluated_permission == "ask":
    approved = approved_by_user(event.name, event.input)
    client.beta.sessions.events.send(
        session.id,
        events=[
            {
                "type": "user.tool_confirmation",
                "tool_use_id": event.id,
                "result": "allow" if approved else "deny",
            },
        ],
    )
    if approved:
        output = call_tool(event.name, event.input)
```

The code acts on the event it received earlier and on the second operator's answer. It doesn't notice that the call has closed in the meantime, so `call_tool` still executes in your system.